Who applies a change on a merchant agent? In the reference implementation at anthropics/commerce-agents, the model does not. An existing agent found letting the model apply merchant writes can be converted to a pattern in which changes are staged first, guardrails apply, and the change is applied on the host's mark. The skill in the commerce-builder plugin that describes this is commerce-merchant-operations, and the code sits in `merchant_agent/changes.py` and `merchant_agent/gates.py`.